**Bounding a turn and noticing why it ended**

An agent serving real users must not send unlimited requests for one question, nor assume that every exit means a finished answer. A Claude API loop in Python can address both points; the cap of 10 here is arbitrary:

```python
for _ in range(10):
    response = send()  # wraps client.messages.create
    messages.append({"role": "assistant", "content": response.content})
    if response.stop_reason == "max_tokens":
        ...  # handle this case
    if response.stop_reason != "tool_use":
        break
    ...  # return tool results
```

`max_tokens` is only one example. The remaining values of `stop_reason` need handling as well.